The first prompt for a gym chain's membership chatbot was one sentence long and told Claude nothing about plans or hours. The developer overcorrected with a rigid script that has no path for a member asking something unplanned.

A prompt for a Claude customer support agent has to satisfy two needs together. It must supply enough direction and context for Claude to respond appropriately, and it must leave enough flexibility for a wide range of customer inquiries. Anthropic's car insurance example shows the ingredients: a short system prompt that gives Claude a role, static blocks of company and product information, and at least 4–5 sample good interactions that represent the ideal exchange. The gym's developer can follow that pattern with a role, membership facts and sample chats, giving Claude material to answer from in place of a fixed script.